**Where an `slch_` identifier goes when removing a channel**

A value that begins with `slch_` identifies a Slack channel in Claude Tag. To remove that channel through the Claude API, place the value at the end of the request path, as in `DELETE /v1/organizations/claude_tag/slack_channels/{id}`. The beta Remove Slack Channel endpoint takes it as a string path parameter, and the name of that parameter is `id`.